**I'm setting up the Zoom plugin's RTMS AI examples and assumed one OpenAI key would cover everything. Is `OPENAI_API_KEY` the only AI key listed?**

No. The Zoom plugin's RTMS AI integration example in the anthropics/knowledge-work-plugins repository lists four variables for AI service keys, one per provider: `OPENAI_API_KEY`, `DEEPGRAM_API_KEY`, `ASSEMBLYAI_API_KEY`, and `OPENROUTER_API_KEY`, the last of which it labels as being for OpenRouter's free models.

```bash
# AI Services
OPENAI_API_KEY=sk-...
DEEPGRAM_API_KEY=...
ASSEMBLYAI_API_KEY=...

# OpenRouter (free models)
OPENROUTER_API_KEY=sk-or-...
```

The sample code reads these from the environment. The Deepgram transcription example, for instance, creates its client with `createClient(process.env.DEEPGRAM_API_KEY)`, and the AssemblyAI example passes `process.env.ASSEMBLYAI_API_KEY` as its `apiKey`.